Rule 1 of a measured latency search, "the wait and the percentile", states which wait in a Claude workload is being optimized and at what percentile. The search compares many changes on an eval, and this rule is written before the first comparison. If the user watches a second wait, any limit on it is included and held to the same test as the quality bar. Where a target exists, the rule defines what meeting it means, for example that the point estimate is under the target in every pass, a pass being one run of a set of configurations over the same tasks.